At 08:00 UTC on March 10, the freshest daily snapshot of Claude Enterprise adoption is usually the one for March 8. The March 9 snapshot typically follows by roughly 13:00–13:30 UTC, or later if an upstream data pipeline is running late. This 1-day lag applies to the Claude Enterprise Analytics API's engagement and adoption endpoints, which return one day's figures for user activity, summaries, projects, skills, and connectors.